`CLAUDE.md` tells Claude how your project works so that it makes good decisions in Claude Code. It suits the guidance you would give a new teammate, such as project conventions, build commands and where files belong. It solves a different problem from permissions: to block an action, use permissions or hooks. Note that a Bash or PowerShell permission rule can miss the same command written another way, so such a rule isn't a security boundary.